**`user_input` in `url_sources`**

`user_input` is an optional key of `url_sources` on the Claude API web fetch tool in the beta Messages endpoint. It decides whether URLs in user messages are fetchable. The key accepts just two values, `{"type": "all"}` and `{"type": "none"}`. The `only` and `except` variants, which filter tool results by tool name, are not accepted here.

```json
{
  "type": "web_fetch_20250910",
  "name": "web_fetch",
  "url_sources": {"user_input": {"type": "none"}}
}
```